To log what went wrong in a failed Claude API call from Python, read the fields of the caught exception. The message in `error.message` is available as `api_message`. The value of `error.type` appears as `type`, the HTTP status as `status_code`, and the request ID as `request_id`. When present, `error.details` and the code inside it are `details` and `error_code`. All six belong to `anthropic.APIStatusError` in the latest SDK version.

```python
client = anthropic.Anthropic()

try:
    client.messages.create(
        model="claude-opus-5-6",
        max_tokens=1024,
        messages=[{"role": "user", "content": "Hello, Claude"}],
    )
except anthropic.APIStatusError as e:
    print(e.request_id, e.status_code, e.type)
    print(e.api_message, e.error_code, e.details)
```